# Three kinds of request field in a message thread

A message thread is a beta feature of the Claude Messages API in which the server briefly holds a conversation, so that later requests carry only new messages. The first request, with `"thread": {"type": "create"}`, is the create request, and the ones after it are continue requests. Request fields fall into three groups according to how they may behave across those requests.

**Create-only fields.** `system` and `tools` go on the create request and on no continue request. Any `cache_control` attached to them travels with them, so it too is sent only at creation.

**Fixed fields.** These must hold an identical value on every request of the thread:

- `model`
- `tool_choice`
- `thinking`
- `mcp_servers`, apart from each server's authorization token
- `context_management`
- `output_config`
- the `skills` in `container`
- top-level `cache_control`
- the set of `anthropic-beta` values

When one of them differs, the API answers with a 400 `thread_fingerprint_mismatch` error, and the error names the fields that changed. A fixed field gets a new value only in a new thread, which means a create request carrying the full conversation.

**Per-turn fields.** `max_tokens`, `stop_sequences`, `stream`, `metadata` and `service_tier` are free to vary from one turn to the next. Fields that belong to neither earlier group can vary as well, with the caveat that `fallbacks` is a special case with rules of its own.

Note that `cache_control` shows up in two groups. On `system` or `tools` it is create-only, while at the top level of the request it is fixed and stays the same throughout. An agent can therefore stream one turn and not the next, or raise `max_tokens` for a long answer, but it cannot switch `tool_choice` without leaving the thread.